**Worked Example: Revising a Long Report with Google Docs Connected to Claude**

This illustrative scenario follows a user who has connected Google Docs to Claude through the Google Docs listing in the Claude marketplace. A colleague has shared a long report with her. Reviewing a shared document, revising a report, and applying feedback across a long document are three of the uses that the listing names.

**Step 1: Link the report.** Claude works on the documents a user links to, so she begins by giving it the report's link.

**Step 2: Ask for a summary.** She has Claude summarize the report before making any changes.

**Step 3: Handle the feedback.** The report contains suggestions from her colleague. The listing says Claude can respond to suggestions and leave comments, so she asks it to answer the suggestions and comment wherever it has questions.

**Step 4: Revise the content.** She requests a rewrite of one weak section and the addition of a missing one. Rewriting and adding sections are both among the listed abilities.

**Step 5: Clean up.** Next she asks Claude to fix the formatting. The report includes tables, images, headers, and tabs, all of which Claude can work with.

**Step 6: Start a related draft.** She also has rough notes to turn into a polished draft, the fourth use that the listing names. She remembers the notes document only by name and wants the draft in a new document. Finding documents by name and creating new ones both call for Google Drive, so she connects it as well.